Three columns sit empty in an architecture document for a subtitle-translation service. The service can reach Claude through the first-party Claude API, Claude Platform on AWS, or Claude Models on Google Cloud (Anthropic managed), and the developer has set aside a day to research how each one keeps prompts.

One answer fills all three columns. Anthropic is the data processor on each, and both cloud offerings retain data under the same policy as the first-party Claude API. Prompts and Claude's outputs are not retained by default, apart from Covered Models, which require 30-day retention unless the organization qualifies to use them with zero data retention. Retained data is never used for model training without express permission, and flagged chats or sessions may be kept for up to 2 years.

Amazon Bedrock and Claude Models on Google Cloud (Google managed) would need columns of their own, because the cloud provider is the data processor there.